A scientific literature-review service runs Claude jobs on workers that are recycled after 45 minutes. Long requests are still in progress when a worker disappears, and the developer wants the API to wrap up sooner.

The control for this is the server timeout, which is how long the Claude API works on one request. The default is 60 minutes. To shorten it, she sends the beta header of Resumable Messages, `resumption-2026-10-08`, and sets `server_timeout_minutes` at the top level of the request body. Resumable Messages is in beta.

The field to add:

```json
{
  "server_timeout_minutes": 30
}
```

The value must be an integer from 15 to 60, so the field can't extend a request beyond an hour or cut it below 15 minutes. A value of 30 leaves her workers room before they are recycled.